**Is a 200 response enough before calling `json.loads` on Claude's output?**

*My Python code checks the HTTP status and then parses. With a JSON schema attached, that should be enough, right?*

No, check `stop_reason` first. Structured outputs constrain Claude's response to a schema, but only two stop reasons are safe to act on. Parse JSON output when `stop_reason` is `end_turn`. For strict tool use (`strict: true` on a tool), read the tool's input only when it is `tool_use`. Under any other stop reason, the output might not match your schema. A refusal, for example, also arrives with a 200 status.

```python
import json
import anthropic

client = anthropic.Anthropic()

response = client.messages.create(
    model="claude-opus-5-6",
    max_tokens=1024,
    messages=[{"role": "user", "content": "Extract the city: Maria flies to Lisbon."}],
    output_config={
        "format": {
            "type": "json_schema",
            "schema": {
                "type": "object",
                "properties": {"city": {"type": "string"}},
                "required": ["city"],
                "additionalProperties": False,
            },
        }
    },
)

if response.stop_reason == "end_turn":
    texts = [block.text for block in response.content if block.type == "text"]
    print(json.loads(texts[-1])["city"])
else:
    print(f"No usable output: {response.stop_reason}")
```